Before approving a switch from Claude Opus 5 to Claude Fable 5.2, the lead of a game-localization pipeline asks what can stay untouched. The pipeline loads entire scripts, returns long translations, caches a glossary, and injects new style rules partway through a job.

Much of it stays. Claude Fable 5.2 uses the same Messages API and tool use patterns as Claude Opus 5, and these carry over:

- the 1M token context window
- 128k max output tokens
- the 512-token prompt caching minimum
- mid-conversation system messages (`role: "system"` messages sent during a conversation)
- the restrictions on prefill and on sampling parameters

Script sizes, output limits and the cached glossary need no resizing for those limits. Other behavior does differ: Claude Fable 5.2 returns a 400 error for disabled thinking and for forced `tool_choice`, so the lead checks those separately.